Olu, a QA lead, is about to hand her Claude Code testing skills to twenty engineers. Several already have skills with similar names, and she also needs a way to tell who is on the latest release after she ships fixes.

Two fields in the plugin manifest cover both worries. The manifest is the optional file `.claude-plugin/plugin.json` in a Claude Code plugin, and `name` is its only required field. The name namespaces the plugin's skills as `/plugin-name:skill-name`. In a plugin called `svg-splitter-review`, for example, a skill runs as:

```
/svg-splitter-review:<skill-name>
```

That prefix keeps Olu's skills from colliding with anyone else's. The `version` field is not required, but she should set it, to a value such as `"0.1.0"`, and version the plugin like any other dependency. Versioning is what makes updates and version tracking work across her team.